**`CC-4410` totals $250 across everything. How can I tell that $200 of it was project work?**

Add `claude_project_id` as a second grouping in your Usage and Cost Analytics API request. In Python, with your Analytics API key in `ANTHROPIC_API_KEY`:

```python
import anthropic

client = anthropic.Anthropic()

rows = client.beta.organization.analytics.cost.list(
    starting_at="2026-12-01T00:00:00Z",
    ending_at="2027-01-01T00:00:00Z",
    group_by=["tags.claude_apps[cost_code]", "claude_project_id"],
    limit=1000,
)
```

For each tag value, add up the rows that have a project ID. That sum, in cents, is the part of the value's cost that comes from projects. Replace `cost_code` with your own tag key, and check the limits on grouping by `tags.claude_apps` before adding this dimension. Reports with chat and session tags are in beta for eligible Claude Enterprise organizations.